A two-person team runs a translation service for restaurant menus. Their agent setup lives in a shared note, and whenever someone changes it, nobody can say afterward what was different last week. They want the configuration reviewed in pull requests and tracked in history like the rest of their code.

The `ant` CLI, the command-line tool for Claude Platform, handles this with its `ant apply` command. It lets the team keep agents, environments, and other Claude Managed Agents resources as files in their repository. Because those resources are ordinary files, version control covers them, so the shared note can be retired. An agent might be defined in a file such as `./agents/summarizer.md`. After the team runs `ant apply`, the IDs of the applied resources are available in `claude-lock.json` for use in later commands.